Looking through the parameters of `sessions.create()` for a place to set an outcome will turn up no such field. In Claude Managed Agents (beta), a session that will pursue a rubric-graded goal is created like any normal session. The goal arrives as an event sent to that session, carrying the task description and the rubric. That event's type is `user.define_outcome`.